**The desktop Code tab in Claude Code 2.1.332**

Claude Desktop includes a Code tab for Claude Code sessions. Version 2.1.332 altered how that tab reads settings, how its plan mode treats certain commands, and how its sessions are named in telemetry.

The first change concerns settings. When the Code tab runs on Anthropic's API, it ignores two kinds of values found in the user's own settings beside a gateway address. One kind is a model id that does not start with `claude`, whether it is the default, side-request, alias or subagent model id. The other is a `CLAUDE_CODE_AUTO_COMPACT_WINDOW` under 200K. For that second case, the `/autocompact` command is to be used instead.

The second change concerns plan mode, one of the permission modes alongside Manual, Accept edits and auto mode. Auto mode has safety checks that judge commands, and sometimes none of them can judge a given command. Plan mode used to refuse in that situation. From 2.1.332 it asks for approval, provided that the plan was entered from Manual or Accept edits. VS Code received the same change.

The third change concerns OpenTelemetry, the format in which sessions report telemetry. The default `service.name` for desktop Code tab sessions became `claude-code-desktop`. Anyone whose filters are keyed on `claude-code` has two options: update the filters, or set `OTEL_SERVICE_NAME` to keep the old name.